**Seeing spend against a cap in US dollars**

A line such as "$271.40 / $500.00 spent this month" tells a developer their estimated spend and the cap that an administrator set on the Claude apps gateway. A status line script can get both figures too, plus the period that the cap covers. Upgrading only one side isn't enough, since the developer's Claude Code and the gateway server must each be on v2.1.284 or later. The line is shown in the **Spend limit** bar of `/usage`.